A podcast network's release bot retries every failed promotion of the show-notes plugin, so it hammers away at builds that were rejected. The developer needs to tell "not yet" from "no."

While content scanning is on, the Claude Enterprise Plugins API answers a request to change the served version (`POST /v1/organizations/plugins/{plugin_id}`) according to that version's `content_scan`:

- Allowed: `null` (never scanned), or `status` `completed` with `assessment` `pass` or `warn`.
- `409 scan_pending`: `status` is `processing`.
- `400 scan_failed`: `completed` with `fail` or `unknown`, or `errored` with a `reason` other than `scan_unavailable`.

The bot can treat the 409 as a scan still running, read `GET /v1/organizations/plugins/{plugin_id}/versions/{version}` until the status changes, and flag the 400 for a person. The remaining case, `errored` with `scan_unavailable`, makes the request check the scan again, and that result determines the response.